Retrieving, updating and deleting a particular session in the Claude platform's beta Sessions API all go through one URL, and the HTTP method selects the action. Reading uses `GET`, deleting uses `DELETE`, and an update is sent with `POST`. In each case the request targets the session by its ID at `/v1/sessions/{session_id}`.

```
GET    /v1/sessions/{session_id}   Get Session
POST   /v1/sessions/{session_id}   Update Session
DELETE /v1/sessions/{session_id}   Delete Session
```